Customer reviews for a furniture marketplace often contain pasted links. The Go service that sorts those reviews strips every URL with a regular expression first, because its author does not want the Claude agent retrieving those pages. The stripping also mangles the text.

Claude Managed Agents lets him turn off the web fetch tool and keep the reviews intact. Web fetch belongs to the agent toolset, whose per-tool settings go in the `Configs` slice. In the Go SDK that slice's element type is `anthropic.BetaManagedAgentsAgentToolConfigParamsUnion`, and the `OfWebFetch` variant takes an `Enabled` flag:

```go
{
    OfAgentToolset20260401: &anthropic.BetaManagedAgentsAgentToolset20260401Params{
        Configs: []anthropic.BetaManagedAgentsAgentToolConfigParamsUnion{
            {OfWebFetch: &anthropic.BetaManagedAgentsWebFetchToolConfigParams{Enabled: anthropic.Bool(false)}},
        },
    },
},
```

This element goes in `Tools` when he calls `client.Beta.Agents.New`. Web search has its own variant, `OfWebSearch`, and its own entry.